# Worked Example: A Security Problem in an Already Deprecated MCP Feature

**Situation.** Suppose a feature of the Model Context Protocol (MCP) core specification was deprecated with the standard twelve-month minimum window. Its deprecation SEP (Specification Enhancement Proposal) has already reached Final. A security advisory about the feature is then published, and a contributor wants the feature gone sooner.

**Step 1: Does the risk qualify?** MCP's feature lifecycle policy allows a shorter window, called expedited removal, when the feature presents an active security risk. The term has a narrow definition. There must be a vulnerability with either a published security advisory or documented in-the-wild exploitation, and no in-place mitigation can exist. The advisory meets the first condition. If the vulnerability can be mitigated in place, the second condition fails and the twelve months stand. Assume here that it cannot.

**Step 2: How short can the window be?** At least ninety days must separate the moment the feature becomes Deprecated from its earliest removal. A sixty-day window breaks the rule, while a ninety-day window is the shortest permitted. A feature becomes Deprecated when the revision carrying its deprecation is released as Current.

**Step 3: Where is the approval recorded?** Because the risk surfaced after the deprecation SEP was Final, the approval goes into a short expedited-removal SEP that references the original. Had the risk been known earlier, the deprecation SEP itself would hold the record.

**Step 4: Who decides?** Core Maintainers must approve the shortened window under the MCP governance decision process. Their approval of an expedited removal is subject to Lead Maintainer veto, as are their approvals of deprecations, removal timing, extensions and restorations.